# Scope notes: where fallback and compaction features apply on Claude message threads

Message threads are in beta (header `message-threads-2026-08-12`) on the Claude API, Claude Platform on AWS, Claude Models on Google Cloud (Anthropic managed), and Microsoft Foundry. A thread stores a conversation briefly on the server, so continue requests carry only new messages. Features used alongside threads each have their own scope.

| Feature | Scope with threads |
|---|---|
| Summary written by your code | Every model and platform that supports threads, with no extra beta header |
| Compaction at a token threshold | Claude API, Claude Platform on AWS, and Claude in Microsoft Foundry |
| Compaction on demand | Not available |
| Server-side fallback | Claude API |

**Summaries.** Earlier turns of a thread can't be replaced, since threads are append-only. Compaction always means a new thread that begins from a summary. Your own summary travels as an ordinary message in a new create request with `system` and `tools`. For a summary that the API writes at a token threshold, a thread accepts one form of the `compact_20260112` edit.

**Fallback.** The scope of the `fallbacks` parameter is the whole thread. Decide at creation, then send it on all requests of that thread or on none. You may change its value between requests.

**Sticky routing.** After a create request or a request without `thread` falls back, later create requests for that conversation that include `fallbacks` might be routed straight to the fallback model for about an hour. Continue requests are outside this behavior, because they neither start it nor use it. Organizations and workspaces that use zero data retention or customer-managed encryption keys are outside it too.